An IT administrator at an architecture firm, Yusuf, is building an inventory of how the firm's Claude agents on Amazon Bedrock are configured. For a given line of work, he wants to record whether tools are switched on and which permission setting is attached.

Get Session Thread (Amazon Bedrock), the Claude API's beta Managed Agents endpoint that retrieves one execution thread of a session, shows this under `agent.tools` in its example response. The array there holds one toolset of type `agent_toolset_20260401`, with a `configs` array and a `default_config`:

```json
"tools": [
  {
    "configs": [],
    "default_config": {
      "enabled": true,
      "permission_policy": {
        "type": "always_ask"
      }
    },
    "type": "agent_toolset_20260401"
  }
]
```

In this example `configs` is empty, `enabled` is `true` and the `permission_policy` type is `"always_ask"`. Yusuf calls `GET /anthropic/v1/sessions/{session_id}/threads/{thread_id}` and copies `default_config.enabled` and `default_config.permission_policy.type` into his inventory.